A paid account can be at risk even when nothing visibly happens. If its usage is minimal and it shows no engagement in the community, those two gaps together indicate risk. The idea that missing signals carry meaning of their own is the third interpretation principle of the "Common Room Signal Types — Interpretation Guide", a reference file belonging to the Common Room plugin's account-research skill.